Workspaces don't exist on Claude Models on Google Cloud (Google managed) or on Amazon Bedrock, whose bedrock-runtime variant is the same in this respect. That affects one beta feature for retrying refused Claude requests on another model at cache read prices. With no workspaces there, those platforms tie the refusal's token to the identity of the caller. The token in question is the fallback credit token, part of the `fallback-credit-2026-07-01` beta.